**Q: I finished all six acts of the Research Desk workshop and want to take it past a demo. Where does it suggest going next?**

Anthropic's Research Desk workshop (`research-desk` in `anthropics/cwc-workshops`, built on Claude Managed Agents) lists four extensions:

- Outcomes with file-based rubrics for richer grading, such as grading the weekly memo against a checklist the PM maintains. An outcome declares what a finished task looks like so a grader can check it.
- More tools for the head-of-research agent, or MCP servers with vault credentials for your own internal data.
- Self-hosted environments, if filings analysis must run inside your network.
- Webhooks instead of the in-process watcher, for production-grade dispatch handling.

It also points to Anthropic's "Scaling Managed Agents" article for the architecture behind the system.